**Getting PowerShell in cloud-provider sessions on Windows**

Someone running Claude Code on Windows with Git Bash installed, through Microsoft Foundry, Amazon Bedrock or Google Cloud's Agent Platform, has to enable native PowerShell execution explicitly. A person signed in with a claude.ai or Console account on the same setup already has it and may instead want it disabled. One variable controls the PowerShell tool (in preview) for both needs: `CLAUDE_CODE_USE_POWERSHELL_TOOL`, where `1` enables it and `0` switches it off.